**One Google service account backs GKE workloads in several places. How do I write a Claude API federation rule that cares where the pod runs?**

Add a `condition` matcher to the federation rule. In Workload Identity Federation (WIF), `condition` takes a Common Expression Language (CEL) expression over the token's claims, and it can scope access to a specific cluster or node pool. An expression that checks the project reads:

```text
claims.google.compute_engine.project_id == "my-project"
```

On GKE with Workload Identity, a token requested from the metadata server with `format=full` includes three claims you can reference:

- `google.compute_engine.project_id`
- `google.compute_engine.zone`
- `google.compute_engine.instance_name`

Make sure your fetch code sends `format=full`, and keep matching `sub` and `email` to identify the service account.